**Immutability of the subscription key**

The subscription key's four components (`principal`, `delivery.url`, `name`, `arguments`) are immutable for a webhook subscription's lifetime in the MCP Events Extension proposal (SEP-3415, 2026-10-05). An `events/subscribe` call that differs in any one addresses a different subscription. Changing the target or filter takes two steps: `events/unsubscribe` for the old subscription and `events/subscribe` for the new one.

```jsonc
// events/unsubscribe params
{
  "name": "incident.created",
  "arguments": { "severity": "P1" },
  "delivery": { "url": "https://proxy.example.com/hooks/client123" }
}
```